**Q: Our supply contract called for goods in several shipments and some were nonconforming. I expect /demand-draft will frame the breach under perfect tender, § 2-601. Right?**

No. For a breach-of-contract demand involving a multi-delivery goods contract under the U.C.C. (multiple shipments, lots or deliveries over time), the /demand-draft skill in Anthropic's claude-for-legal repository tells Claude to default to the installment-contract framework of U.C.C. § 2-612, "substantial impairment of the value of the installment." That framework takes the place of § 2-601's perfect-tender rule and § 2-711's single-delivery buyer's-remedies framework. Perfect-tender framing under § 2-601 is what the skill uses for a single-delivery breach. Its rule is explicit: single delivery uses § 2-601, installment uses § 2-612, and "Do not conflate them."